**`marketplace_validate_deadline_exceeded`: what is it?**

It means the validation ran out of time. In the Plugins API for Claude Enterprise, a call to `validate_repository` or `validate_archive` (the endpoints that preview a plugin marketplace synchronization) can run for up to 120 seconds. One that hasn't completed within that window returns a report containing `manifest_error_code: "marketplace_validate_deadline_exceeded"`. The `manifest_error_code` field is set when nothing could be validated, so this report tells you nothing about individual plugins.

The 120-second ceiling matters for your client too. Set its timeout well over 120 seconds. With a shorter timeout, or one of exactly 120 seconds, your client can give up on a slow validation before the report comes back.